Refunds and returns, fulfillment status, and low-stock alerts on moving products are the Shopify items that appear on the Watch List of an owner's pulse report. The one Shopify pull that lands elsewhere is orders and revenue, taken for the current day and the trailing 7 days, which belongs under Revenue & Sales. This mapping from Shopify data to report sections is set by business-pulse, a skill in the Small Business plugin from Anthropic.